**Q:** I'm new to Claude Tag and can't find the master switch that decides whether Claude is on across our Slack. Where does it live, and can I flip it myself?

**A:** It's the setting named **Enable Claude Tag in Slack**, the organization-wide default. An organization owner changes it in claude.ai, on the **Slack** page of Claude Tag settings: https://claude.ai/admin-settings/claude-tag/channels/slack. If you aren't an owner, ask one.

Check one thing first: if Claude Tag read-only mode is on, the owner turns that mode off before turning off the default. Also make sure Claude is already turned on in your approved channels, since turning it off by default affects channels that are in use. The Claude Tag API (beta, Claude Enterprise organizations only) lets you set up those approved channels.